Reaching Claude through Amazon Bedrock or Google Cloud's Agent Platform, the routes called 3P, does not move Claude Code outside Anthropic's standard terms, and neither does any other platform. A company asking which contract covers its Claude Code usage looks to the commercial agreement it already has, just as a company calling the Claude API directly (1P) does. The exception is a different arrangement that Anthropic and the customer have mutually agreed on.